**Solving every case the same way**

Rosa, a retail store manager studying for consulting interviews, notices that she opens each case by cutting costs. She suspects she overlooks other routes but can't see what they are.

After finishing a practice case with Claude, she can ask it to describe other valid approaches. A follow-up prompt for this reads: "What would a different but equally strong approach look like? Show me an alternative analytical path I could have taken."

Claude's description of another valid approach shows Rosa a new way to solve the same case. Comparing it with her own work helps her identify gaps in her methodology and expands her analytical toolkit. She asks by continuing the conversation in which she uploaded the case and shared her recommendation.